Maintainer nominations in the Model Context Protocol (MCP) project involve a sponsor and an approving group. The sponsor is one person who is either a Maintainer or a Core Maintainer. The approval comes from the Core Maintainers, who provide project-wide technical leadership. This differs from the Member role, where a nomination is approved by no-objection.